# How much support belongs on a task: the ELA scaffold cap

Anthropic's `k12-lesson-differentiation` skill, one of the agent skills included with Claude for Teachers, adapts an existing lesson into below-, at- and above-level tiers. Its English language arts (ELA) reference limits how many scaffolds a task may carry. A scaffold is a support, such as a graphic organizer, that structures a student's thinking without doing the thinking for them.

The limit is called the scaffold density cap: 1–2 embedded scaffolds per task. The reference reasons that too many supports shift cognitive load toward navigating the supports and away from engaging with the text or the writing. It rates over-scaffolding as equally harmful as under-scaffolding.

Only one of three kinds of support is counted. Embedded scaffolds are printed on every task, such as an organizer, a sentence support or an annotation cue, and they count toward the cap. Header-level features, meaning a vocabulary box or sentence supports at the top of the page, do not count. Teacher-side supports, such as read-aloud permission, conferring prompts and manipulatives, are also outside the cap.

Within the cap, order matters. Claude is told to pick a primary scaffold first. A second is added only when it brings a genuinely different mode, as a linguistic frame does beside a visual organizer. If the second asks for the same mental work as the first, it is dropped.

For below-level students, rule R7 lowers the ceiling further as the tasks go on. Task 1 is scaffolded and may have up to 2 embedded supports. Task 2 is guided, with up to 1. Task 3 and later tasks are independent, with none. The exit ticket serves as the mastery check and carries 0–1. The stated goal is a true fade (2 → 1 → 0), not uniform scaffold density across all tasks.